The code execution tool, a server tool on the Claude API, has dated versions that differ as follows. `code_execution_20250522` is the legacy version and handles Python only. `code_execution_20250825` extends it with Bash and file operations. `code_execution_20260120` adds programmatic tool calling from inside the sandbox. `code_execution_20260521` states the per-cell time limit in the tool description.